Before shipping an "Ask Claude" button in her company's handbook site, web developer Soo-jin wants proof that clicking such a link really brings up the desktop app on every kind of laptop her coworkers use. She would rather not deploy a test page just to find out.

A Claude Desktop deep link, meaning a URL with the `claude://` scheme, can be tested from the command line on each operating system.

On macOS, in Terminal:

```
open "claude://claude.ai/new?q=Hello"
```

On Windows, in Command Prompt:

```
start "" "claude://claude.ai/new?q=Hello"
```

On Linux, in a terminal:

```
xdg-open "claude://claude.ai/new?q=Hello"
```

The Windows command includes an empty pair of quotes ahead of the URL. In all three cases Claude Desktop should open a new chat with "Hello" prefilled in the prompt field, and the system launches the app first if it's closed. Soo-jin can then swap in her own URL-encoded link.